`system` and `tools` are create-only fields in a message thread, a beta feature of the Claude Messages API that keeps a conversation on the server for a short time. The create request is the first request of the thread, marked `"thread": {"type": "create"}`, and it carries both fields together with any `cache_control` placed on them. Continue requests, which send only the messages added since the previous response, leave both fields out. Including either one on a continue request returns a 400, even when its value is `null`.